A company sells a Claude-based tutoring platform and offers Enterprise Frontier Safeguards (EFS) to the businesses that license it. An admin wants the curriculum staff's own prompts covered too and isn't sure where to begin.

The starting point for EFS, which is in beta on Claude Platform, is the Verification Portal at portal.anthropic.com. The staff need an internal organization, a separate organization for employees' use of Claude, which can be created or linked there:

1. In the portal, select the organization that carries customers' traffic.
2. Under **Programs**, find the **Enterprise Frontier Safeguards** card and follow its setup steps.
3. If the portal says it copies zero data retention (ZDR) to the organization being created, wait until Legacy ZDR is on there.
4. Set up EFS in a new workspace in the internal organization.

The link is permanent and requires an admin of both organizations.